**Programmatic Tool Calling and round-trips**

Programmatic Tool Calling (PTC) on the Claude API removes the need for a round-trip through the model for each tool invocation, since Claude writes code that calls the tools in the Code Execution environment. This substantially reduces end-to-end latency for multiple tool calls. For contrast, the Claude Cookbook's Python tutorial on PTC, published November 24, 2025, shows a regular tool calling run with `claude-sonnet-4-6`. There, fetching expenses with `get_expenses`, checking budgets with `get_custom_budget` and writing the final analysis each took a separate API response.